The application's page for Enterprise Frontier Safeguards (EFS, in beta) in Anthropic's Verification Portal is where a company that applied from a vendor's link follows its review. It shows when to expect a decision, along with anything the applicant has to answer or try again. The decision itself comes from Anthropic by email. A company planning to use EFS should spend the wait preparing for the program requirements, since meeting them can take time.